**Q: `aws:SourceArn` or `aws:SourceAccount` for a CMEK key policy on Claude Platform on AWS? Either, both?**

Use `aws:SourceArn` only. For a customer-managed encryption key (CMEK) on Claude Platform on AWS, Anthropic's calls to your key send the source ARN and nothing for the source account. An `aws:SourceAccount` condition therefore makes attaching fail, and it has to come out of both service principal statements in the key policy.

The `aws:SourceArn` condition stays. Don't remove it, even while troubleshooting. If your key policy doesn't list workspaces, confirm that this condition matches the ARN of the workspace you're attaching the key to. Once the policy is corrected, click **Save** again to retry the attach.